**Can a prompt hook on `PermissionDenied` tell Claude Code to retry?**

It can't. By the time `PermissionDenied` fires, the denial has already happened, so `ok: false` from a prompt hook (`type: "prompt"`) has no effect. The event reads exactly one output, `hookSpecificOutput.retry`, and neither prompt hooks nor agent hooks (`type: "agent"`) are able to set it. `PermissionDenied` does accept all five hook types (`command`, `http`, `mcp_tool`, `prompt`, and `agent`), but being accepted doesn't give an LLM-evaluated hook access to that field. Use a command hook on `PermissionDenied` when you want to return `retry`.